While adapting Anthropic's teacher skills for a district pilot, a developer notices that a civics lookup needs a state name, and he asks why a nationwide search will not do.

The Learning Commons Knowledge Graph, the connector that supplies Claude with academic standards, has a `Multi-State` jurisdiction, and it carries no Social Studies standards. For that reason the `k12-lesson-differentiation` skill in Anthropic's k12-teacher-skills repository makes the jurisdiction required for this subject. Claude is told to resolve the standard with `find_standard_statement`, passing the subject and the U.S. state, and to search by the standard code if the source lesson names one:

```
find_standard_statement(code=<code>, academicSubject="Social Studies", jurisdiction="<state>")
```

When no code is provided, the skill has Claude start with a keyword search, where `keywords` is a list of topic words or phrases and a standard matches if any of them appears in its description.